Four Microsoft security products can receive input from the same endpoint security and management product. Microsoft Entra ID Conditional Access is fed device posture, Microsoft Defender XDR is enriched, Microsoft Sentinel receives a stream of endpoint telemetry, and Microsoft Security Copilot has Tanium data and skills surfaced in it. These integrations with the Microsoft security stack belong to Tanium Cloud, as described in its Claude Marketplace listing.